When someone should no longer be a member of an organization, the Claude API handles the removal with a single request. The client sends a DELETE to `/v1/organizations/users/{user_id}`, putting the departing member's User ID in place of `{user_id}`. The endpoint that answers this request is named Remove User, and its job is removing a member from the organization.